Picture a product built on Claude Managed Agents (beta) that serves Alice and many other end users, each with their own third-party credentials. The developer can look after the product itself through the `agent` resource and handle each person through `session` resources. What makes this split possible is that the vault reference, the pointer to a user's stored credentials, is a per-session parameter.